`AWS authentication failed` is what Claude Code displays when Amazon Bedrock returns a 401, even though a 401 from Claude Platform on AWS or the Mantle endpoint shows as `AWS credentials expired or invalid`. The difference exists because Bedrock does not use 401 to report an expired token; it uses 403 for that. A 401 from the Bedrock endpoint typically originates elsewhere in the request path, for example at a corporate proxy, and a credential refresh can't fix such a cause.